Requests pile up on a product manager's desk at a software startup, each asking the company's AI assistant to do one more thing. She wants to know how another team decides where to stop.

Rocket Money faces the same pull with Rowan, its financial assistant built on Claude. Speaking with Anthropic about where Rowan is headed, Aaron Dignan, VP of Product & AI, said the scope within money alone is almost endless, "so the discipline is staying focused rather than saying yes to everything." His reason is that specialization is what keeps each agent focused and high quality, which fits Rocket Money's hypothesis that people will eventually hire a handful of specialized agents. The plan he stated follows from that: Rocket Money will put "real walls" around what Rowan is and stay focused.